An `UnhandledMatchError` that shows up while building a message, after a PHP project upgraded its Claude API SDK to API version `2026-10-21`, can come from arguments left in the old positional order. PHPStan, the PHP static analyzer, won't have flagged it. The same mistake produces a `TypeError` if the content is a list or the role is passed as an enum case. Look for a `MessageParam::with()` call that still puts content ahead of role, since `role` now leads. One repair is the role's own class:

```php
UserMessageParam::with('Hello, Claude'); // was MessageParam::with('Hello, Claude', 'user')
```